# Two pairs of Claude API latency levers that look alike

Some ways of shortening a wait on the Claude API sound interchangeable, yet they answer different workloads.

## Prompt caching and message threads

Both deal with input that repeats, but the repetition takes different forms.

**Prompt caching** suits a long prompt that is read afresh on each call. Order matters: static content belongs at the top, since dynamic text placed above the cache breakpoint (the point that ends the cached prefix) is read cold, without help from the cache. A short prompt can show a large cost saving from caching and still no visible gain in seconds.

**Message threads** suit a conversation that keeps getting longer and is uploaded again with every request. They are added on top of caching, so adopting threads is no reason to remove it. Leave them out when a task makes only one call, when the application rewrites earlier history, or when the workload needs context editing or compaction.

## Parallel subagents and concurrent tasks

Both run work side by side, but at different levels.

**Subagents** apply inside one agent task whose independent subtasks currently run in sequence. Every subagent may get its own model and its own effort setting. The bill can grow, because each one reads a separate context, and requests that are sent together do not share a cache.

**Concurrent tasks** apply to a whole job with a finish time to beat, such as tagging a product catalog. Independent tasks run at once until rate limits become the bound. A related move for such a job is packing, which means placing several items in one request. Packing alters what the model reads, so quality has to be checked on the project's eval.